The outbound allowlist for a ski resort's lift-status servers is managed by an outside contractor, and a request to add `api.anthropic.com` came back declined. The developer still wants Claude to answer staff questions from the lift-status service.

An MCP tunnel in Claude Enterprise can be deployed under that limit by using your own certificates, which is the right choice when a deployment can't be given a setup token or access to `api.anthropic.com`. The developer creates the certificate authority (CA), and an Owner (Owner or Primary Owner) adds it in claude.ai. The tunnel stack then needs a connect token, but no setup token and no access to that host.

One decision remains. With your own CA, the stack's setup component issues and renews the proxy's server certificate. With your own server certificate, the developer issues, checks and renews it.